**Reading the body of a passing telemetry destination test**

After a telemetry destination accepts the test span, the Claude API answers with this JSON:

```json
{"result": {"type": "success"}, "type": "telemetry_destination_test"}
```

Two `type` fields appear in it. The outer one, `"telemetry_destination_test"`, identifies the kind of object, while the one nested in `result` carries the outcome. The object as a whole is a `TelemetryDestinationTestResponse`, the return value of the Test a Telemetry Destination endpoint.